**How Claude reads editor errors and warnings from a JetBrains IDE**

The errors and warnings that a JetBrains IDE displays in the editor, known as inspection diagnostics, are available to Claude in a connected Claude Code session one file at a time. Claude can name the file it wants. If it names none, the diagnostics come from whichever file is in the active editor. The read-only tool behind this comes from the plugin's `ide` MCP server and appears to hooks as `mcp__ide__getDiagnostics`.